Over an SSH session, a greenhouse operator asks Claude questions from a Python script. The script collects the whole answer and prints it at the end, which feels frozen, and it never says how the request ended or which model replied.

The request already uses `stream=True` with server-side fallback, the Claude API beta (header `server-side-fallback-2026-07-01`) that retries refusals on another model. Two cases in the event loop's `match event.type` supply the display:

```python
case "content_block_delta":
    delta = event.delta
    if delta.type == "text_delta":
        print(delta.text, end="", flush=True)
case "message_delta":
    print(f"\n{model} {event.delta.stop_reason}")
```

The first case prints each piece of text as it comes. The second reports the model and the outcome. `model` is a variable set from `event.message.model` at `message_start` and updated to `block.to.model` at each `fallback` block. A printed `refusal` means that no model answered, so the text is discarded.